**Does Anthropic have anything written on rolling out Claude Code beyond a small pilot team?**

Yes. Anthropic publishes a guide on claude.com about scaling agentic coding across your organization. Its stated subject is "How to transform your engineering organization with Claude Code, from pilot to production," so it covers the path from a first trial to production use. Claude Code is the agentic coding tool the guide is built around, and the guide shares best practices for rolling out agentic coding tools across a whole organization. It is arranged in chapters and opens with a foreword, Chapter 01, that sets out the scaling problem technical leaders face.